**A one-line cleanup that could erase a day's work**

An embedded developer checks out SVN copies through a Claude Code `WorktreeCreate` hook and sometimes mounts a test disk inside them. His cleanup idea is a bare `rm -rf`.

That command belongs in a `WorktreeRemove` hook, but only after two checks. Claude Code looks for changes with git, so it doesn't see uncommitted work in a worktree that isn't in a git checkout. And `rm -rf` also deletes the files on a mounted disk. His command hook reads `worktree_path` from stdin and tests both:

```bash
DIR=$(jq -r .worktree_path)
if [ -n "$(svn status "$DIR")" ]; then
  echo "uncommitted work" >&2; exit 1
fi
if mount | grep -qF "$DIR"; then
  echo "disk mounted inside" >&2; exit 1
fi
rm -rf "$DIR"
```

A non-zero exit with the directory still present makes the removal fail, and the worktree stays on disk.